To nudge Claude Code's effort one level higher or lower from the prompt input, for this session alone, use a keyboard shortcut. Going up a step, say medium to high, takes `Shift+Up` or `Ctrl+X =`. Going down a step takes `Shift+Down` or `Ctrl+X -`. The `Ctrl+X` forms are two separate presses: let go of Ctrl first, then hit `=` or `-`, because some terminals, Apple Terminal among them, don't transmit `Ctrl+=`. Whether these keys work depends on your Claude Code version and how you connect to Claude.